The Helm chart for running sandboxes on Kubernetes is the tool to use when you host Claude Managed Agents self-hosted sandboxes on Kubernetes. Self-hosted sandboxes, which are in beta, shift the agent's tool execution out of Anthropic-managed cloud sandboxes and into infrastructure you control. Anthropic continues to run the agent itself, while the tool calls execute in your Kubernetes-hosted sandboxes.